**One of my subagents keeps getting stuck on hard migrations. Can I tell it in its prompt to ask the advisor when that happens?**

That instruction would have nothing to act on. The advisor in Claude Managed Agents (beta) is a model that the session's primary thread can consult mid-turn for strategic guidance, and only the primary thread has that access. Subagents, the agents that the primary thread delegates tasks to, can't consult it.

You can route the problem upward instead. The primary agent reads what each subagent reports, so have the subagent report where it's blocked. The primary agent can then consult the advisor and send the subagent a follow-up message with `send_to_agent`. Advisor models aren't available on Amazon Bedrock.